# Postmortem Exercise: An Agent That Lost Context Without an Error

In this hypothetical incident, a research agent upgraded from Claude Opus 5.5 to Claude Opus 5.6 loses material during long sessions while the logs show no failed requests. Four behavior differences explain the losses.

**Finding 1: tool results disappeared.** The agent uses context editing, a beta feature that can clear old tool results from a conversation. It relied on the warning that Claude Opus 5.5 receives before the clearing. Claude Opus 5.6 receives no warning. *Action:* make sure that the agent saves the results it needs in time.

**Finding 2: a summary ended mid-sentence.** Compaction, also in beta, has the model write a summary of the conversation. Claude Opus 5.6 produces longer ones than Claude Opus 5.5, and the agent's low `max_tokens` truncated one. A low value can also leave the summary missing altogether. *Action:* leave room for the summary.

**Finding 3: reasoning didn't follow a model switch.** Some turns went to a different model. Thinking blocks from Claude Opus 5.5 carry over to several other models, but those from Claude Opus 5.6 don't, and the API drops them from such requests. *Action:* keep sending the full history, which lets Claude Opus 5.6 read its own blocks when the conversation returns to it.

**Finding 4: reasoning didn't follow an account switch.** A scheduler resumed sessions under an unlinked account (on the Claude API, an account is an organization). Claude Opus 5.6 blocks function only in the producing account or a linked one, and the API drops them anywhere else. Claude Opus 5.5 blocks have no such tie. *Action:* resume each conversation where it began.